**Q: Weird result: I sent `block_binding` to a Claude model that doesn't have preserved thinking, and the response still listed dropped thinking blocks. I thought the setting did nothing there?**

Both observations are correct. Under the `thinking-binding-controls-2026-08-01` beta header, `thinking.block_binding` is a no-op on a model without preserved thinking, the feature that ties a thinking block to the `system` prompt, `tools` and messages before it.

A separate model check decides whether the current model can read a given thinking block at all, and drops from that check are still reported. Look at the `reason` on each `input_transformations` entry: `model_binding_mismatch` means the conversation moved to a model that cannot read the block. It isn't a sign that your code edited history. One limit applies even here: `block_binding` with thinking `"disabled"` is a 400 on every model.